**I only edit instructions and domain entries on our Claude Tag Bundles, never repos. Do "Bundle errors" even apply to me?**

They can. In the Claude Tag API, a beta that's available to Claude Enterprise organizations only, a Bundle error can come from a request to change any of five things: a Bundle's instructions, repositories, plugins, credentials, or domain entries. Both of the edits you make are on that list.

Every Bundle error has status `400`, so the status alone won't tell you which one you hit. Read `error.details.error_code`, where the Bundle error codes are `bundle_on_call`, `bundle_attachment_not_supported`, `cmek_operation_unsupported`, and `cmek_not_ruled_out`. If a code arrives that you don't recognize, handle it by its HTTP status.